# Decision guide: setting up and maintaining fraud-detection reference data

These situations arise when running the fraud-detection skill from the healthcare plugin in Anthropic's anthropics/healthcare repository.

**If no reference data is present yet,** run `node scripts/fetch-reference.js <quarter>`. A single run fetches everything the detectors join claims against: about 32 public tables in `reference.duckdb` and the prose policy documents in `policy/`. The repository itself holds none of it, since the data is populated at runtime and never committed.

**If disk space is a question,** expect `data-cache/reference/<quarter>/reference.duckdb` to occupy about 2GB for some 37M rows.

**If the default location does not suit,** set `$CLAUDE_HEALTHCARE_DATA` to override the parent of `~/.claude/data/healthcare/fraud-detection/`. Do not write to the plugin install path. It is a versioned cache, and its contents are wiped on upgrade.

**If `data-cache/corpus.duckdb` is missing,** see `LOAD-CLAIMS.md`, which is the route for populating that file.

**If detector D4 needs its coverage data,** look to the tables `article_x_*`, `lcd*` and `ncd_*`. They hold Medicare Coverage Database Articles, LCDs and NCDs, which link HCPCS and ICD-10 codes. The fetch kind is `mcd-coverage`, the cadence is rolling, and the exports `current_article`, `all_lcd` and `ncd` come from downloads.cms.gov with one zip nested inside another.

**If a federal download answers with a 404,** the skill's `REFERENCE-DATA.md` says the filename pattern has shifted, as happens every few quarters with the NCCI edit files, the Physician Fee Schedule (PFS) file and the add-on code (AOC) file. Look up the current name on data.cms.gov or the dataset's CMS landing page, then update the URL template in `SOURCES` within `scripts/fetch-reference.js`.

**If only the name changed,** keep the `ingest` spec as it is. Editing it is warranted only when the shape of the file has changed as well.